**`anthropic.Anthropic()` with no arguments**

`anthropic.Anthropic()`, called without a key, builds the Python SDK client for reading a Safety Case's flagged messages on Claude Platform through the Safety Cases API (beta):

```python
import anthropic

client = anthropic.Anthropic()
```

No key is passed because the SDK, like the CLI, gets the `flagged_messages:read` access token from your sign-in or your federation settings. Before running the code, unset `ANTHROPIC_API_KEY` and `ANTHROPIC_AUTH_TOKEN`, along with any other variable that overrides the token.